One boolean, `egress.gateway_enabled`, has two effects on a self-hosted Claude Managed Agents server. Set to `true`, it makes the server work with the egress gateway, through which sandboxes reach allowed public hosts. It also makes the server accept vault credentials of type `environment_variable`. The default is `false`, so a server that never sets it accepts no credential of that type. Its environment variable is `CMA_EGRESS__GATEWAY_ENABLED`.